Removing event listeners is handled by a cleanup function in the Zoom plugin's React `LiveTranscription` sample for the Zoom Video SDK for Web. One `useEffect`, depending on `client`, `transcriptionClient` and `interimMap`, adds two subscriptions through `client.on` and returns a function that undoes both through `client.off` using identical handler references. The pairs are `handleCaption` for `caption-message` and `handleEnable` for `caption-enable`. The handler definitions are left out of this excerpt.

```typescript
useEffect(() => {
  client.on('caption-message', handleCaption);
  client.on('caption-enable', handleEnable);

  return () => {
    client.off('caption-message', handleCaption);
    client.off('caption-enable', handleEnable);
  };
}, [client, transcriptionClient, interimMap]);
```